`client.messages` is where prompt caching lives in the Python and TypeScript SDKs for the Claude API. No beta prefix is involved: the standard Messages method, `create`, sends cached and uncached requests alike. In Python, a request with automatic caching adds a top-level `cache_control` field to the ordinary call:

```python
client = anthropic.Anthropic()

response = client.messages.create(
    model="claude-opus-5-6",
    max_tokens=1024,
    cache_control={"type": "ephemeral"},
    system="You are an AI assistant tasked with analyzing literary works.",
    messages=[{"role": "user", "content": "Analyze the major themes in 'Pride and Prejudice'."}],
)
```

TypeScript uses the same method path, `client.messages.create(/* ... */)`.